"Which of these volumes holds the mixes from that one session?" asks a developer at a music practice app. His team runs the agent stack on Docker Compose for testing and on Kubernetes in production, and he has been opening volumes one by one to find out.

The names follow a pattern on a self-hosted Claude Managed Agents server, and the pattern differs by platform:

| Platform | Name of the session's `/workspace` volume |
| --- | --- |
| Docker Compose | `<project>-ws-<session-id>` |
| Kubernetes | `workspace-<sandbox-name>` |

On the test stack, he needs the project name and the session ID. In production, he needs the name of the sandbox, because the Kubernetes pattern is built from it. Once he has the right volume, he mounts it read-only and copies the files with a tool that doesn't follow symbolic links, such as `tar`.